`AnthropicInferenceAccess` and `AnthropicReadOnlyAccess` are examples of the managed IAM policies for Claude Platform on AWS. Although their names begin with "Anthropic" and Anthropic operates the inference stack, the policies come from AWS, which supplies the platform's IAM-based access control. They belong to a set of five policies meant for common access patterns.